The floor view in Claude for Manufacturing's daily-production-report skill is a plant schematic designed to prevent several misreadings. One is a machine with no row in the export drawn red at 0% OEE (overall equipment effectiveness), which a meeting would read as a breakdown; such a machine shows *no data* in neutral grey. Another is a schematic that looks live but is a day old, so it carries the line "State as of the last export, [timestamp]. Not live."